# Code review: a Claude Desktop bootstrap configuration

A colleague submitted this JSON, to be served from a bootstrap URL (remote configuration) to devices running Claude Desktop v1.46388.1 or later. The same change also sets `inferenceModelPricing` so that users see costs.

```json
{
  "bootstrap": { "relaunchEnforcementHours": 12 },
  "workspace": { "egressProxyUrl": "http://proxy.example.com:8080" }
}
```

**Comment 1: the relaunch value is on a dead path.** A breaking change in v1.46388.1 (2026-09-04) relocated the nested served field from `bootstrap.relaunchEnforcementHours` to `lifecycle.relaunchEnforcementHours`. That release stopped reading the old location, and older releases do not read the new one. The flat MDM name, `relaunchEnforcementHours`, did not change.

**Comment 2: the proxy will not be applied.** `egressProxyUrl` (proxy server URL) and `egressProxyPacUrl` (proxy auto-config URL), both strings added in v1.44121.1 (2026-09-02), belong under `workspace`, so the placement is right. The delivery channel is wrong: Claude Desktop reads them only from device management or a local configuration file. Remove the value from the served file.

**Comment 3: pricing needs its switch.** From v1.44121.1, `inferenceModelPricing` and `inferenceModelPricingMultiplier` apply only while `inferenceModelPricingEnabled` is `true`. Without it, the Usage page shows token counts and no cost estimate.

**Suggestion:** if you also want to set the configuration re-check interval, the integer key `configRecheckIntervalMinutes`, new in v1.46388.1, goes in the same `lifecycle` object.

Revised served file:

```json
{
  "lifecycle": {
    "relaunchEnforcementHours": 12,
    "configRecheckIntervalMinutes": 30
  }
}
```